**Code review: porting a skill upload from Claude Platform on AWS to Microsoft Foundry**

The existing script creates a skill version (a new upload of an existing skill's files) on Claude Platform on AWS, and it is correct as written:

```bash
curl https://aws-external-anthropic.$AWS_REGION.api.aws/v1/skills/$SKILL_ID/versions \
    -H 'Content-Type: multipart/form-data' \
    -H 'anthropic-version: 2026-10-21' \
    -H "Authorization: Bearer $ANTHROPIC_AWS_API_KEY" \
    -H "anthropic-workspace-id: $ANTHROPIC_AWS_WORKSPACE_ID" \
    -F 'files[]=@/path/to/file'
```

The proposed Microsoft Foundry port swapped the host and the key variable but kept the `/v1/skills/...` path and the Bearer header.

**Comment 1, path.** On Microsoft Foundry, `/anthropic` comes before `/v1/skills`. The host is `$ANTHROPIC_FOUNDRY_RESOURCE.services.ai.azure.com`.

**Comment 2, credentials.** Please replace `Authorization: Bearer` with `api-key`. That is the header the Foundry form of this request uses for its key.

**Comment 3, optional headers.** Create Skill Version defines `anthropic-version` and `anthropic-workspace-id` as optional strings. The AWS request sends both of them. The Foundry request sends `anthropic-version: 2026-10-21` and has no workspace header, so the AWS workspace line should go.

**Comment 4, upload contents.** The body stays `multipart/form-data`, with `files[]` holding the array of files. Before merging, confirm that the uploaded files share one top-level directory and that SKILL.md is at its root, since the endpoint requires both.

Requested revision:

```bash
curl https://$ANTHROPIC_FOUNDRY_RESOURCE.services.ai.azure.com/anthropic/v1/skills/$SKILL_ID/versions \
    -H 'Content-Type: multipart/form-data' \
    -H 'anthropic-version: 2026-10-21' \
    -H "api-key: $ANTHROPIC_FOUNDRY_API_KEY" \
    -F 'files[]=@/path/to/file'
```